The mabl MCP server, by the claim of its plugin listing in the Claude marketplace, "lets teams move at the speed of agentic development without giving up the quality, compliance, and control that business-critical applications require." The listing presents this as the result of the server's capabilities: working with automated end-to-end test suites, analyzing failures and generating custom reports, with evidence retained for auditability.